An IT administrator at a school keeps a staff handbook that is revised a couple of times a year. Teachers ask the school's Claude-based assistant about it daily, and she would like the assistant to have the text on hand with fewer API calls per question.

Resources in MCP (Model Context Protocol) suit this. A resource is data an MCP server exposes so that it can go directly into a prompt. Resources are particularly useful in three situations:

- The content is static or semi-static and is frequently referenced.
- The goal is to reduce the number of API calls.
- The content should be immediately available in the prompt context.

Her handbook matches all three. She exposes it as a resource on the MCP server, and the application reads it through the MCP client and places the text in the prompt.